Hana runs operations at a small consultancy and uses Claude Code for more than programming. She heard that Anthropic publishes plugin collections beyond the main one, but they don't appear among the plugins she can browse.

Alongside the official `claude-plugins-official` marketplace, Anthropic publishes topic-specific marketplaces, such as `anthropics/skills` and `anthropics/knowledge-work-plugins`. A marketplace is a catalog of plugins defined in a repository, and these topic-specific ones are added by hand. In a Claude Code session, Hana uses the form `/plugin marketplace add <owner>/<repo>`:

```
/plugin marketplace add anthropics/knowledge-work-plugins
/plugin marketplace add anthropics/skills
```

Once a marketplace is added, she runs `/plugin`, and the **Discover** tab lists plugins from all her marketplaces, including the new ones.